A growth director weighing a content platform wants to see what happened at named companies, in numbers, before she books a demo.

Anthropic's case study of AirOps, whose Claude-powered platform generates and evaluates content for AI search visibility, reports results for three customers. Chime saw a 3x increase in citations along with an 89% reduction in the time spent creating content. Carta quadrupled its quarterly top-of-funnel output, going from 5 articles to 20, which is a 300% increase in content velocity, and pages built with AirOps had a 75% citation rate. LegalZoom shortened its Reddit response workflows from 48 hours to under 30 minutes. Each figure belongs to one customer and one measure: citations and creation time for Chime, output and citation rate for Carta, and response workflow time for LegalZoom.